**When a stopped session's conversation is gone from disk**

A row in Claude Code agent view, the research-preview list of background sessions, can refuse to open with a message that there is nothing to resume. This happens when the session is stopped and transcript cleanup has already removed its saved conversation. If you want the task attempted again from the prompt that started it, use `claude respawn <id>`. If you only want the row gone, use `claude rm <id>`, bearing in mind that Claude Code can refuse to delete it.